**OAuth token refresh and its effect on the old access token**

Refreshing a customer's OAuth tokens in Claude Platform linked billing (beta) replaces their access token and revokes the earlier one. Any Claude API request that still carries the earlier token then fails with 401 `authentication_error`, so send the newest token every time. Because an ordinary refresh causes a revocation, seeing "revoked" in `error.message` isn't enough to conclude that the connection, the record tying the customer's Claude organization to your user profile, has ended.